**Why a debug print can break a Python MCP server**

Corrupted JSON-RPC messages and a broken server are what follow when a Model Context Protocol (MCP) server running over STDIO sends its own text to standard output. In Python, a single line such as `print("Processing request")` causes this, since stdout is the default destination of `print()`. The fix is to remove every `print()` call and log through the standard library `logging` module, which writes to stderr. The underlying rule for STDIO-based MCP servers is never to write to stdout.